**I keep seeing both `attachments` and `attachment` in hillclimb state files. Is one of them a typo?**

Both are real, and they sit on different objects. The hillclimb state schema (v2) separates what goes into a case from what comes out of a run.

`Example.attachments` (plural) is an `Attachment[]` of input artifacts. The report shows them above the first user turn in the transcript view. `RepResult.attachment` (singular) belongs to one rep, a single run of the case, and is a plain string holding the relative path to that rep's output screenshot. It is not an `Attachment` object.

```json
{
  "id": "ui-3",
  "prompt": "Rebuild this mockup as a web page.",
  "attachments": [{ "ref": "inputs/mockup.png" }],
  "results": {
    "v1": [{ "scores": { "fidelity": 7 }, "attachment": "shots/ui-3-v1.png" }]
  }
}
```